An administrator who wants to compare a skill's activity in claude.ai, Claude Code, Cowork and Office Agent can read all four from one row. That row holds `chat_metrics`, `claude_code_metrics`, `cowork_metrics` and `office_metrics`, and Office Agent activity appears separately under `excel`, `outlook`, `powerpoint` and `word` inside `office_metrics`. Such rows have the type `BetaAnalyticsSkillActivity` and fill the `data` array returned by Get Skill Usage (`GET /v1/organizations/analytics/skills`), a beta Claude API endpoint for Claude Enterprise organizations that is called with a `read:analytics` key.